**Blocking Claude Code sessions that bypass the Claude apps gateway**

*Sign-in goes to our gateway now. How do I make Claude Code refuse any session that isn't on it?*

Add `"allowedProviders": ["gateway"]` beside the login keys in `managed-settings.json`. Claude Code then refuses sessions that aren't on the gateway named by `forceLoginGatewayUrl`. This needs Claude Code v2.1.285 or later.

```json
{
  "forceLoginMethod": "gateway",
  "forceLoginGatewayUrl": "https://claude-gateway.internal.example.com",
  "parentSettingsBehavior": "merge",
  "allowedProviders": ["gateway"]
}
```

Exclude the machine that hosts the gateway from this key, because `claude gateway` refuses to run where `allowedProviders` is set. If your users run Claude Desktop, its Cowork and Code tab sessions must match the list too.